For an agent's results to be retrievable from a Claude Managed Agents (beta) session, both sides have a part. The application, written here with the Python SDK, calls `client.beta.files.list` with the session ID as `scope_id` and `betas=["managed-agents-2026-04-01"]`, then picks out the downloadable entries, because mounted inputs are listed too. The agent's part is to write its files in the directory that this listing covers, which is `/mnt/session/outputs/`.

```python
files = client.beta.files.list(
    scope_id=session.id,
    betas=["managed-agents-2026-04-01"],
)
outputs = [f for f in files.data if f.downloadable]
```